**`name` and `type` in a Claude Managed Agents `configs` entry**

`name` identifies an entry in the `configs` array of `agent_toolset_20260401`, while `type`, which is optional, types it. This arrangement came with the Claude Managed Agents update of August 19, 2026. In the typed SDKs, the update turned `configs` entries into per-tool types. Requests that passed only `name`, `enabled`, and `permission_policy` were unaffected and continued to work.